The fine-tuning process for legal summarization with Claude, currently available only through Amazon Bedrock, has four steps in this order:

1. **Identify errors:** collect cases where Claude's summaries are inadequate.
2. **Curate a dataset:** pair the original legal documents with corrected summaries.
3. **Perform fine-tuning:** retrain the model on that dataset.
4. **Improve iteratively:** add new examples where Claude underperforms.

Fine-tuning here means training Claude on custom data that fits your summarization needs.